Serving a supported model and listing it in `GET /v1/models` can still leave Claude for Outlook messages failing when a user's token isn't allowed to call that model. Some LLM gateways return HTTP 401 in this case, and logging out doesn't help and deletes saved Outlook conversations. On an `anthropic`-format gateway that restricts each key or team to certain models, the remedy belongs to the IT team: add the Outlook-supported model ID, for example `claude-opus-5`, to the key's or team's model list.